`--work-secret-file /dev/stdin` is how `ant beta:worker run` receives its credential inside a sandbox in the anthropics/claude-quickstarts NVIDIA OpenShell demo. A work item's `secret` bundles the session token with other tokens the worker does not use. The host script `on-work.sh` keeps the session token, drops the rest and pipes the result in. The token is never placed in a file, on a command line, in the sandbox definition that the OpenShell gateway stores, or in the worker's environment.